**A checklist for blank `user.id` fields**

An event-ticketing chatbot sets an attendee ID as baggage (key-value pairs in the W3C `baggage` header) before every Anthropic SDK call, yet its Claude API spans show no `user.id`. Four causes are worth checking in turn.

1. The W3C baggage propagator may be missing. The SDK writes headers with your application's OpenTelemetry propagator, so register it. Every SDK needs this except C#.
2. In TypeScript, a context manager must be registered as well.
3. The ID may contain an email address. The API drops such values, so send an opaque ID.
4. The organization may have a HIPAA or FERPA data-handling restriction with Anthropic. In that case the API never sets `user.id`, whatever the code sends.